**I assumed a Claude API request has to use one cache lifetime for everything. My policy manual barely ever changes, but the chat history is short-lived. Am I stuck choosing?**

No. Mixed TTLs (time to live, meaning how long cached content is kept) are one of the reasons to use explicit breakpoints, the `cache_control` markers you place yourself, up to four per request. You can give persistent content such as the policy manual a 1-hour cache and give ephemeral content such as conversation history a 5-minute cache. Write pricing differs between the two: caching for five minutes costs 1.25× the normal input rate, and caching for one hour costs 2×. Auto caching provides only a single sliding breakpoint, so this layered setup calls for explicit markers.